**Step 1 of `aia-generation`: the risk track**

Step 1 of the `aia-generation` skill, in Anthropic's ai-governance-legal plugin, selects the risk track (fast or full) before intake begins. Tier definitions and fast-track criteria come from `## Use case registry` and `## Governance tiers` in the team's practice profile, not from any hardcoded regime-specific framework. The skill also has Claude research the applicable risk classification framework for each regime in the user's regulatory footprint.